Web search, extended thinking, and research are three Claude capabilities for finding information and solving problems, and each fits a different need. Web search answers straightforward factual queries in one or two tool calls (a tool call is a single use of a tool, such as running a search). Extended thinking handles complex reasoning that needs no recent information from the web. Research gathers information comprehensively and turns it into an in-depth report. Extended thinking and research can also be combined.